`#next_page?` and `#next_page` are methods on paginated list responses in the Anthropic Ruby SDK. The first tells whether another page of results follows, and the second fetches it. Used together in a loop, they give more granular control over Claude API pagination than the automatic iterator `auto_paging_each`.

```ruby
anthropic = Anthropic::Client.new
page = anthropic.messages.batches.list(limit: 20)
loop do
  page.data&.each { |batch| puts(batch.id) }
  break unless page.next_page?
  page = page.next_page
end
```